**Finding the right setting names without guessing**

Marta, a consultant setting up self-hosted Claude Managed Agents sandboxes on a client's Kubernetes cluster, stares at an empty settings file. On an earlier project with other software, a typo in a key name went unnoticed for a week, so she plans to proofread every line twice.

The Helm chart `cma-sandboxes`, which installs the sandboxes, gives her three aids inside its `chart/` directory in the anthropics/anthropic-cli repository:

- `examples/` has a complete settings file for each kind of cluster, so she can begin from the one that matches the client's.
- `values.yaml` documents every setting, so she can look up what each one means.
- `values.schema.json` refuses a misspelled setting, so a mistyped name is rejected instead of slipping through.

Marta picks the matching example, checks her changes against `values.yaml`, and lets the schema catch spelling mistakes.